A greenhouse grower's developer has a tool server that adjusts irrigation schedules, and it accepts any request that reaches it. His sign-in service also runs only on the internal network, so he wonders whether he can skip logins once staff reach the tools from claude.ai.

He plans to use an MCP tunnel in Claude Enterprise, which exposes a private Model Context Protocol (MCP) server to members as a custom connector. The tunnel carries requests, but it does not authenticate the callers who send them. That job stays with the server: each MCP server behind the tunnel should require authentication, using OAuth.

A private sign-in service is no reason to drop this. When the OAuth authorization server is private too, OAuth sign-in can be set up through the tunnel. The grower's irrigation server therefore requires OAuth, and the internal authorization server handles sign-in over the tunnel.